A developer of a sensor-monitoring dashboard believes pipes are banned in his agent's shell. His Python filter splits each command with `shlex.split`, checks the first token against an allowlist and refuses tokens that are shell operators. Then `cat data.txt|grep x` passes.

This is a known limit of that style of check for Claude's bash tool (`bash_20250124`), in which the application executes commands that Claude requests. Chaining with `&&`, pipes and redirection are caught when spaces surround the operator. Without spaces, the tokenizer yields `data.txt|grep` as a single token, which matches no operator.

The filter therefore works as a tripwire for blatant mistakes and cannot serve as an enforcement boundary. Actual control comes from isolation, so he should run the entire bash session in a container or a virtual machine.